**I assumed Claude Code only trusts the CA certificates it ships with and ignores whatever my OS trusts. Right?**

No, the default uses both. The environment variable `CLAUDE_CODE_CERT_STORE` takes a comma-separated list of CA certificate sources for TLS connections, and its default is `bundled,system`. The `bundled` source is the Mozilla CA set shipped with Claude Code, while `system` is your operating system's trust store.

There is a runtime condition: Claude Code reads the `system` store only on runtimes that have `tls.getCACertificates`. That means the native binary, or Node 22.15 or later if you installed through npm. An npm install on an older Node version won't read the OS store.

```bash
export CLAUDE_CODE_CERT_STORE="bundled,system"
```